**Managing a telemetry destination's workspaces in the Claude API**

*Question: I'm new to the organization endpoints in the Claude API. What can I actually do with the workspaces tied to a telemetry destination?*

Each telemetry destination has a workspace list, and the Claude API gives you three operations for managing it. You can list the workspaces on it, add one workspace, or remove one workspace. All three sit under `/v1/organizations/telemetry_destinations/{destination_id}/workspaces`, where `{destination_id}` identifies the destination:

```
GET    /v1/organizations/telemetry_destinations/{destination_id}/workspaces
POST   /v1/organizations/telemetry_destinations/{destination_id}/workspaces/{workspace_id}
DELETE /v1/organizations/telemetry_destinations/{destination_id}/workspaces/{workspace_id}
```

The `GET` request reads the list, `POST` adds an entry, and `DELETE` takes one off. Adding and removing both name the workspace in the path through `{workspace_id}`.